**Q: Deploying the Statement Auditor managed-agent template from anthropics/financial-services. Which env vars, which command?**

Export two environment variables, `ANTHROPIC_API_KEY` and `NAV_MCP_URL`, then run the deploy script with the slug `statement-auditor`:

```bash
export ANTHROPIC_API_KEY=sk-ant-...
export NAV_MCP_URL=...
../../scripts/deploy-managed-agent.sh statement-auditor
```

Replace the `sk-ant-...` and `...` placeholders with your own values. The `../../scripts/` path is the one given in the README of the `managed-agent-cookbooks/statement-auditor` directory. For the templates in this Anthropic repository, the script uploads skills, creates the leaf workers, and calls `POST /v1/agents` with the resolved config. Example steering events for Statement Auditor are in `steering-examples.json`.